When the maintenance agent of a solar installer's monitoring app tries to file an issue in the wrong project, the on-call engineer kills the whole run and starts over with a longer prompt. All he really wants is to say no and point the agent elsewhere.

A denial in Claude Managed Agents (beta) does that. For a call whose `evaluated_permission` is `"ask"`, send a `user.tool_confirmation` event with `result` set to `"deny"` and a `deny_message`:

```json
{
  "type": "user.tool_confirmation",
  "tool_use_id": "sevt_011CZkZcNqT9bT4Xuw6Zr3Mo",
  "result": "deny",
  "deny_message": "Do not create issues in the production project. Use the staging project."
}
```

The tool does not run. The agent receives a tool result saying the call was rejected, with the `deny_message` included, so the explanation reaches it inside the same session. Once the engineer has resolved all blocking calls, the session continues without a restart.